**Q: The task-management skill in Anthropic's productivity plugin isn't something I invoke myself, correct? It looks like reference material for Claude.**

Correct. The skill's frontmatter, the metadata block at the top of its `SKILL.md` in anthropics/knowledge-work-plugins, marks it as not user-invocable:

```yaml
name: task-management
description: Simple task management using a shared TASKS.md file. Reference this when the user asks about their tasks, wants to add/complete tasks, or needs help tracking commitments.
user-invocable: false
```

The description names three situations in which the skill should be referenced: the user asks about their tasks, the user wants to add or complete tasks, or the user needs help tracking commitments. Asking what is on your list, or saying that you finished something, falls under those cases.